The position table in Step 3 of the alts-brief skill, from Anthropic's Claude for Financial Advisors plugin, has one row per position and nine columns: Fund, Manager/Strategy, Commitment, Called-to-Date, NAV (net asset value), Unfunded, Recent Activity, Lockup/Liquidity and As-of Date. Recent Activity lists the fund's capital calls and distributions from the lookback window. After them comes any upcoming call for that fund, marked upcoming with its amount and due date, so that the cash flag in Step 4 has a row to cite.